**Okay, I've written my audio listener class and I have the audio controller pointer from the Zoom Windows Meeting SDK. How do I connect the two and actually mute somebody?**

Pass the listener to the controller's `SetEvent` method, then call the controller's methods. This is the third and last step in the pattern from the Zoom plugin's architecture guide, which sits in Anthropic's knowledge-work-plugins repository: `controller->SetEvent(listener)` first, feature calls afterwards. With `audioCtrl` as the `IMeetingAudioController*` and `MyAudioListener` as your class derived from `IMeetingAudioCtrlEvent`, the guide's example reads:

```cpp
audioCtrl->SetEvent(new MyAudioListener());
audioCtrl->MuteAudio(userId, true);  // Use feature
```